"What do I need to collect first?" asks a new engineer at a slide-deck generator, assigned to work out which business clients can get a no-retention option.

The job is Claude Platform's eligibility check for offering zero data retention (ZDR) to end customers (the company's own customers) on certain models. It has five prerequisites:

- Legacy ZDR, needed only if the company separates traffic by workspace.
- Accepted **Platform Zero Data Retention terms**. Anthropic's eligibility list is available only after the company accepts them.
- A list of end customers with each company's legal name and primary domain.
- A user profile for every end customer the engineer will mark.
- Credentials with the developer role or higher: CLI sign-in on the engineer's own machine, or a Workload Identity Federation token with the `workspace:developer` scope for a workload.

Accepting the terms too early can give ZDR to ineligible end customers.